An account manager looks after several related companies in eSentire Atlas. Before a client call, he wants to sort out which organization is which, how they are arranged, and whether one customer sits beneath another. He asks a colleague whether the Claude plugin the team is considering has anything for that.

The plugin is atlasFindings, listed on the Claude marketplace for searching, investigating and acting on eSentire Atlas data. Four of its 19 tools concern organizations and customers:

- `find_org_list`
- `get_organization`
- `get_organization_tree`
- `verify_child_customer`

The first three have names that point to organizations: a list, a single organization and an organization tree. The fourth, `verify_child_customer`, is the one tool whose name refers to child customers. The remaining atlasFindings tools are named for tickets, findings, assets, vulnerabilities, missing patches and signal data.